Writing an application that talks to your own Managed Agents server is a task Claude can assist with, and so are setting that server up and operating it. One step comes first in self-hosted Claude Managed Agents: let Claude read the version-specific guide that is packed in the archive of your release. Open the archive and point Claude at `operator-guide.md`.